Short captions for a pet-adoption site's photos seem too simple to need reasoning, so the developer turns it off in a shared Python config used for several Claude models. Some calls succeed and others come back with a 400.

In the Claude API, `thinking={"type": "disabled"}` is not accepted everywhere. Claude Opus 5 accepts it only when `output_config.effort`, the effort setting, is `high` or lower; pairing it with `xhigh` or `max` returns a 400. Claude Opus 5.6, Claude Sonnet 5.6 and Claude Opus 5.5 always think, and they return a 400 for `disabled` at every effort level.

The config should branch by model:

```python
# Claude Opus 5: valid at low, medium or high
opus_5 = {"thinking": {"type": "disabled"}, "output_config": {"effort": "low"}}

# Claude Opus 5.6, Claude Sonnet 5.6, Claude Opus 5.5: omit thinking
always_on = {"output_config": {"effort": "low"}}
```